**Q: I lead a team and want to hand the `anthropic` Python SDK 0.x to 1.x upgrade to a junior developer. Which parts need my sign-off?**

Most of the upgrade consists of mechanical fixes for breaking changes, such as renames and call-site edits, and those are safe to delegate. Six items are decisions for whoever owns the project:

1. Raising the Python floor to 3.10 and changing the CI matrix.
2. Editing `httpx` imports to `httpx2`, or calling `httpx2.alias_httpx()` instead.
3. Whether any call relies on `temperature`, `top_p` or `top_k`.
4. The model for each `completions.create` call ported to the Messages API.
5. Headers spelled in two casings so that both were sent.
6. Amazon Bedrock regions, and code that consumed Bedrock invocation metrics.

Ask your developer to list these for you instead of guessing.